**Using AWS keys to list a vault's credentials**

With an AWS access key ID, secret access key, session token, region and workspace ID in shell variables, curl can fetch a vault's credentials using SigV4 request signing. The key pair goes to `--user`, and the region goes into both the hostname and the `--aws-sigv4` string, which ends in `aws-external-anthropic`.

```bash
curl https://aws-external-anthropic.$AWS_REGION.api.aws/v1/vaults/$VAULT_ID/credentials \
    -H 'anthropic-version: 2026-10-21' \
    -H 'anthropic-beta: managed-agents-2026-04-01' \
    --aws-sigv4 "aws:amz:$AWS_REGION:aws-external-anthropic" \
    --user "$AWS_ACCESS_KEY_ID:$AWS_SECRET_ACCESS_KEY" \
    -H "x-amz-security-token: $AWS_SESSION_TOKEN" \
    -H "anthropic-workspace-id: $ANTHROPIC_AWS_WORKSPACE_ID"
```

This is the Claude Platform on AWS form of the beta List Credentials call.